Aisha builds alerts for a travel booking company, and her new rule keeps firing because a trace export still shows `timeout`, although traces are arriving normally. Her rule treats any error message as a current problem, which doesn't fit how an Anthropic telemetry destination records failures.

Under `delivery_health.traces`, `last_error` describes the most recent failed delivery and `last_error_at` gives its time. The two always change together, and a later successful delivery doesn't clear them, so an old `timeout` stays visible after recovery.

The fix is to compare two times from the `anthropic_beta_telemetry_destinations` data source in the public beta Anthropic Terraform provider. If `last_success_at` is later than `last_error_at`, a delivery has succeeded since that failure. Aisha rewrites the rule to stay quiet in that case, and she handles a `null` `last_success_at`, which means no delivery has succeeded yet.